**The clinical trial eval in AI Fluency for Scientists (beta)**

Claude Academy's AI Fluency for Scientists (beta) course shows a real eval, a reusable quality check, for an AI that reviews clinical trial documents. Each flagged error was graded against seven criteria, three of which are shown:

- **Is the error real?** The document's own text proves it, such as two sections giving different sample sizes.
- **Does it affect the results?** Correcting it would change the success rule, the stated statistical power or the width of the confidence intervals.
- **Is it a mistake, not a choice?** It fails if the document explains the choice or a careful author could reasonably have intended it.